**Questions and Answers: The `rivet-sdk` Skill**

*Where does the skill live?*
It belongs to the Zoom plugin, a partner-built Claude plugin found at `partner-built/zoom-plugin` in Anthropic's anthropics/knowledge-work-plugins repository on GitHub.

*What is it for?*
It is a reference skill for the Zoom Rivet SDK, a Node.js server framework for Zoom integrations. It is intended for use once work has been routed to a Rivet-based server workflow and the task is implementing auth handling, webhook consumers, API wrappers, multi-module composition or Lambda receiver patterns.

*Does a user invoke it directly?*
The skill is marked `user-invocable: false` and acts as background reference. Ten triggers are declared for it: "rivet", "zoom rivet", "@zoom/rivet", "rivet javascript", "rivet sdk", "rivet webhook", "rivet oauth", "rivet lambda", "rivet team chat" and "rivet chatbot".

*What does it say about AWS Lambda?*
Among its scenarios is an AWS Lambda webhook processor, which uses Rivet's `AwsLambdaReceiver`.

*Which skills does it chain to?*
Its chaining list names four. The `oauth` skill handles OAuth architecture and grant selection. The `rest-api` skill covers API endpoint semantics and request payload details. The `team-chat` skill deals with Team Chat app cards, command and bot UX. The `video-sdk` skill supplies Video SDK API-specific behavior and BYOS context.

*Is there help for debugging?*
The skill's `RUNBOOK.md` is a preflight and debugging checklist described as taking 5 minutes.